`npm install (bot) failed` is an error from Agent Battle setup that the `/cwc-setup` playbook in anthropics/cwc-workshops attributes to a likely corporate npm registry. The fix removes the bot's `node_modules` and `package-lock.json` and reinstalls from the public registry:

```bash
(cd bot && rm -rf node_modules package-lock.json && npm install --registry=https://registry.npmjs.org)
```

After that, `./setup.sh` is run again.